Identity binding for elicitation is a security requirement in the Model Context Protocol (MCP) 2026-07-28 specification. Elicitation is the mechanism through which a server requests additional information from a user by way of the client. The rule states that servers MUST bind elicitation requests to the client and user identity. The obligation rests on the server, it is mandatory rather than recommended, and it names both identities: that of the client and that of the user.